`aws-external-anthropic` is the host prefix and SigV4 signing name for token counting on Claude Platform on AWS. The call is a POST to `/v1/messages/count_tokens` with `anthropic-version: 2026-10-21`. Besides curl's `--aws-sigv4` and `--user` options, it sends the AWS session token in `x-amz-security-token` and the workspace ID in `anthropic-workspace-id`:

```bash
curl https://aws-external-anthropic.$AWS_REGION.api.aws/v1/messages/count_tokens \
    -H 'Content-Type: application/json' \
    -H 'anthropic-version: 2026-10-21' \
    --aws-sigv4 "aws:amz:$AWS_REGION:aws-external-anthropic" \
    --user "$AWS_ACCESS_KEY_ID:$AWS_SECRET_ACCESS_KEY" \
    -H "x-amz-security-token: $AWS_SESSION_TOKEN" \
    -H "anthropic-workspace-id: $ANTHROPIC_AWS_WORKSPACE_ID" \
    -d '{"messages": [{"content": "Hello, world", "role": "user"}], "model": "claude-opus-5-5"}'
```